**Reviewing a teammate's MCP tunnel deployment: there's no `ANTHROPIC_SERVICE_ACCOUNT_ID` anywhere. Did they forget it?**

Nothing is missing. In MCP tunnels on Claude Platform (research preview), the setup component, which is the `setup` binary in the `mcp-proxy` image, works out the service account from the Workload Identity Federation rule. That is why `setup init` doesn't require `ANTHROPIC_SERVICE_ACCOUNT_ID` as a separate setting. In your review, check instead for `ANTHROPIC_FEDERATION_RULE_ID`, `ANTHROPIC_ORGANIZATION_ID`, and exactly one of `ANTHROPIC_IDENTITY_TOKEN_FILE` or `ANTHROPIC_IDENTITY_TOKEN`. The `ANTHROPIC_WORKSPACE_ID` variable is optional, so its absence is also acceptable.